**What a production Zoom Team Chat bot requires**

HTTPS and public accessibility are both required of the URL that serves a Zoom Team Chat bot in production, according to the chatbot setup example of the Zoom plugin, a partner-built plugin in Anthropic's knowledge-work-plugins repository. Deploying the server is not the last step. Zoom Marketplace keeps the address entered earlier, such as the ngrok address used for local testing, so the developer must also enter the production URL in the app's Bot Endpoint URL setting.